**Claude Desktop on third-party (3P) and LLM gateways**

Claude Desktop on third-party (3P) can use an LLM gateway that the organization hosts as its inference provider. LiteLLM, Portkey, and an in-house proxy are all examples of such a gateway. Once it is configured, sessions in the Claude tab and the Code tab send their model requests to the gateway. The gateway forwards each request to the provider that serves the Claude models, and the responses come back through the gateway. The gateway has to implement the Anthropic Messages API.